**Troubleshooting: follow-up messages return to the Claude model that refused**

*Symptom.* A request to Claude Opus 5.5 on the Claude API was refused, meaning the model declined it. A fallback model, the second model that takes over a declined request, produced the answer. In this case it was `claude-opus-5`. The application's logs then show the user's next message being answered on Claude Opus 5.5 again.

*Expected behavior.* Once a fallback model has answered, the later turns belong on that model. Here the follow-up should run on Claude Opus 5.

*What to check.* The mechanism that holds the conversation in place depends on how the fallback happened.

1. **The request used server-side fallback**, the kind requested with the `fallbacks` field. Sticky routing is the mechanism that keeps later turns on the model that answered, so start the investigation there.
2. **The application used client-side fallback.** Its fallback state does the same job on the client side. Check whether that state is in effect for the follow-up request.
3. **The application retried in its own code.** A hand-written handler has three jobs: detect the refusal, send the request to a second model, and keep the conversation there. If the handler stops after the second job, the third is missing. Record which model answered, and use that model's ID on your platform as `model` for the following turns.

*An exception to rule out.* Claude Haiku 5.5 has no server-side fallback and no fallback credit. With `fallbacks: "default"` its declined request stays declined, and a `fallbacks` list returns a 400 error. After a Claude Haiku 5.5 refusal, server-side fallback never moves the conversation to another model. A retry on another model is still possible, and it pays the full price of writing the fallback model's cache.